# Worked example: reading a Managed Agents session thread object

The Claude API's beta Archive Session Thread endpoint responds with a `BetaManagedAgentsSessionThread`. This excerpt is shortened:

```json
{
  "id": "sthr_011CZkZVWa6oJjw1rgXZpnBt",
  "type": "session_thread",
  "session_id": "sesn_011CZkZAtmR3yMPDzynEDxu7",
  "status": "idle",
  "agent": {
    "type": "agent",
    "id": "agent_011CZkYqphY8vELVzwCUpqiQ",
    "version": 1,
    "name": "Researcher",
    "execution_identity": {"type": "service_account"}
  },
  "usage": {
    "active_seconds": 0,
    "input_tokens": 0,
    "output_tokens": 0,
    "server_tool_use": {"web_fetch_requests": 0, "web_search_requests": 3}
  }
}
```

The full object also has `archived_at`, `created_at`, `updated_at`, `parent_thread_id`, `stats` and `workflow_run_id`.

Start with `status`. This thread's current execution status is `"idle"`, and the alternatives are `"running"`, `"rescheduling"` and `"terminated"`.

Next comes `agent`. With `type: "agent"`, the unabridged snapshot adds `description`, `model`, `system`, `tools`, `skills` and `mcp_servers` to the fields shown. The multiagent roster is not among them, and you read that from `Session.agent`. The `execution_identity` value, `{"type": "service_account"}`, indicates that runs carry no customer-named principal. This execution principal was copied from the agent when the session was created, and this agent type always includes the field.

Finally, `usage` is an object rather than null, which means the thread has gone idle at least once. Its figures are cumulative. `server_tool_use` records three web search requests, and it would be absent if server-tool tracking were not yet available for the thread. `active_seconds` mirrors `stats.active_seconds` so that `usage` carries each quantity behind the thread's price. The excerpt omits `cache_read_input_tokens`, `cache_creation`, which is broken down by cache TTL, and `list_cost`.